Dmitri keeps a plugin in `plugins/my-plugin`, right beside his TypeScript entry file. A plain `"./plugins/my-plugin"` is resolved against the `cwd` option, and he wants the location tied to the script itself.

With the TypeScript Claude Agent SDK, he computes the path from the module's own URL using `fileURLToPath` from `node:url`, then hands the result to the `plugins` option:

```typescript
import { query } from "@anthropic-ai/claude-agent-sdk";
import { fileURLToPath } from "node:url";

const pluginPath = fileURLToPath(new URL("./plugins/my-plugin", import.meta.url));

for await (const message of query({
  prompt: "What custom commands do you have available?",
  options: {
    plugins: [{ type: "local", path: pluginPath }]
  }
})) {
  if (message.type === "assistant") {
    console.log(message.message.content);
  }
}
```

`import.meta.url` refers to the script, so the path follows the file. It must point at the plugin's root directory, the parent of folders such as `skills/`.